# Comparison: reading text and tool input from streamed events in Ruby, Go and C#

When the Claude SDK tool runner (beta), the helper that runs tools and loops over API calls for you, is streaming, each turn arrives as events. Two kinds of content are commonly pulled out: pieces of text, and partial JSON for a tool's input. Each language selects them in its own idiom.

**Ruby** matches on event classes. Create the runner with `tool_runner`, then call `each_streaming`, whose block receives a stream for each turn:

```ruby
client = Anthropic::Client.new
runner = client.beta.messages.tool_runner(
  model: Anthropic::Model::CLAUDE_OPUS_5_6,
  max_tokens: 1024,
  tools: [CalculateSum.new],
  messages: [{role: "user", content: "What is 15 + 27?"}]
)

runner.each_streaming do |stream|
  stream.each do |event|
    case event
    when Anthropic::Streaming::TextEvent
      print event.text
    when Anthropic::Streaming::InputJsonEvent
      print event.partial_json
    end
  end
  puts
end
```

`CalculateSum` is a tool class defined by the application. One `case` is enough: `TextEvent` exposes `text` and `InputJsonEvent` exposes `partial_json`.

**Go** needs two type switches. The outer one, on `event.AsAny()`, picks `anthropic.BetaRawContentBlockDeltaEvent`. The inner one, on that event's `Delta.AsAny()`, yields `anthropic.BetaTextDelta` with `.Text` or `anthropic.BetaInputJSONDelta` with `.PartialJSON`. A case for `anthropic.BetaRawMessageStopEvent` is a place to print a line break.

**C#** chains try-pick calls for text:

```csharp
if (
    streamEvent.TryPickContentBlockDelta(out var deltaEvent)
    && deltaEvent.Delta.TryPickText(out var textDelta)
)
{
    Console.Write(textDelta.Text);
}
```

Go and C# both unwrap the event first and the delta second, while Ruby reads the value straight from a typed streaming event.